zoom-chatbot-claude-sample is one of Zoom's official Team Chat sample applications, written in Node.js and rated Intermediate in the Zoom plugin for Claude. The plugin's sample selection guide gives three reasons to choose it: you want to integrate an LLM (large language model), you need conversational AI, or you want to see LLM integration patterns.